**AirOps Next**

AirOps Next comprises three named parts: Quill, Playbooks and Inbox. The company AirOps built it on top of two foundations, Claude Managed Agents and the Claude Agent SDK. The experience of building AirOps Next was the subject of the company's session at Code w/ Claude 2026, which dealt with shipping agents into the specialized professional workflow of content marketing.